An HTTP 400 from the Claude API with type `invalid_request_error` and the text "This model does not support assistant message prefill. The conversation must end with a user message." means the request closed on a prefilled assistant message. Claude Mythos Preview returns this error, as do Claude 4.6 and later models, because none of them support prefilling assistant messages.